"🎉 implementation complete" is the completion signal in Anthropic's archived riv2025-long-horizon-coding-agent-demo, where an autonomous agent builds a full-stack app from a GitHub issue. When the agent outputs this text, `claude_code.py`, the file that runs the agent loop, detects it. The orchestrator, `bedrock_entrypoint.py`, then takes three actions on GitHub: it posts to the issue, marks it complete and closes it. This is the last of eight steps in the request lifecycle.